**Q: Am I right that Step 2 of the clinical-trial-protocol skill writes a small JSON file alongside the protocol draft?**

Yes. Step 2 (Protocol Foundation) of this skill in the anthropics/healthcare repository has Claude create `waypoints/02_protocol_metadata.json`, about 1KB in size. Its descriptive fields look like this:

```json
{
  "intervention_id": "[from metadata]",
  "intervention_name": "[from metadata]",
  "protocol_version": "1.0 Draft",
  "protocol_date": "[current date]",
  "study_design": "[from Step 1]",
  "enrollment_target": "[from Step 1]",
  "primary_endpoint": "[generated in Section 4]",
  "duration_months": "[from Step 1 or generated]",
  "regulatory_pathway": "[IDE or IND]"
}
```

The full file also holds status fields and notes. The version is set to "1.0 Draft". The regulatory pathway is IDE for medical devices or IND for drugs, and the primary endpoint comes from Section 4 of the newly drafted protocol.